**Extracting a label when a thinking block may come first**

The first block of a Claude Haiku 5.5 response is not always the answer: a thinking block can appear ahead of it. Code that extracts a classification label therefore filters by block type. In the Claude Cookbook guide "Classification with Claude", the answer arrives as `<category>Label`, so the Python function `simple_classify` collects every block where `b.type == "text"` and returns whatever follows the opening tag.

```python
text = "".join(b.text for b in response.content if b.type == "text")
label = text.split("<category>")[-1].strip()
```